Before each release, Yusuf, a build engineer at a robotics startup, eyeballs his team's add-on catalog for mistakes. Sometimes it sits in a repository and sometimes it arrives as a packed archive. He wants his Go pipeline to run a proper check on either form.

The Anthropic Go SDK (anthropic-sdk-go) has two beta validation methods for plugin marketplaces. `ValidateArchive` calls POST /v1/organizations/plugin_marketplaces/validate_archive, and `ValidateRepository` calls POST /v1/organizations/plugin_marketplaces/validate_repository.

```go
// archiveParams is an anthropic.BetaOrganizationPluginMarketplaceValidateArchiveParams
report, err := client.Beta.Organization.PluginMarketplaces.ValidateArchive(ctx, archiveParams)

// repoParams is an anthropic.BetaOrganizationPluginMarketplaceValidateRepositoryParams
report, err = client.Beta.Organization.PluginMarketplaces.ValidateRepository(ctx, repoParams)
```

Neither method takes a marketplace ID argument, only the context and its params value. Both return `*anthropic.BetaPluginMarketplaceValidationReport`, so Yusuf can choose the method by input type and handle the resulting report in one place.